**Q: I'm a beginner following an older tutorial that creates a Skill in Python with `display_title` and refers to versions by a timestamp. Why doesn't it match my SDK?**

The tutorial describes the beta Skills namespace before version 1.2.0 (2026-08-27) of the Anthropic Python SDK. In that release, `BetaSkill`, the Skill object from `client.beta.skills`, switched from `display_title` to `display_name`, and the `create()` keyword changed the same way. The field `latest_version` became `latest_version_id`.

Versions changed too. `BetaSkillVersion`, the type for a skill version, became addressed by its `id`, which starts with `skver_`, and the Unix-timestamp `version` field was removed.